The plan for a comic-book localization pipeline has three tiers: a series editor agent, a chapter manager under it, and a letterer and a translator under each manager. The developer intends to give the chapter manager its own helper list and then list that manager under the editor.

Claude Managed Agents (beta) supports one level of delegation only. A coordinator declares its roster in the `multiagent` field, and an agent placed on that roster must not have a `multiagent` field of its own. The chapter manager cannot be both a roster member and a coordinator.

Flattening the design solves it. The series editor becomes the coordinator and rosters the letterer and the translator directly, both created without `multiagent`. The chapter manager's rules about who handles what move into the editor's `system` prompt. Each rostered agent can be spawned many times, so several chapters still proceed in parallel threads.